**Change, remove, never add: updating a Managed Agents session's spending cap**

Two edits to a spending cap are possible once a Claude Managed Agents session (beta) exists: a session update can set a different limit or take the limit away. The third edit, adding a cap through an update, is not allowed. The decision to limit list-priced spend therefore has to be made when the session is created, by including the optional, create-only `budget` field. Its `amount` is in cents, so the cap below is $25.00.

```json
"budget": {
  "type": "limit",
  "max_list_cost": { "amount": "2500", "currency": "USD" }
}
```